**Q: I've used the Claude Code CLI for ages and tried adding `--desktop` today. It errored out about signing in. Doesn't the flag work on its own?**

No, it has a sign-in requirement. The `--desktop` flag in Claude Code needs you to be signed in with a Claude account. When you aren't, Claude Code shows this error:

```
--desktop requires signing in with a Claude account
```

The message is specific about the kind of sign-in that it expects, which is a Claude account. Sign in with yours, then run your command with `--desktop` again.